A member of a Claude Team plan who sees a map or a set of image results in Claude is seeing the plan's default behavior, because Team plans ship with both features on. Using them means that some data goes to outside providers, namely Google for maps and Bing for images. The Enterprise plan differs, starting with both features off. Maps and image search results belong to what Claude calls visual and interactive content.